**Are workload authorization grants only for Managed Agents on the Claude API? We run the self-hosted version.**

They reach your setup too. On December 9, 2026, workload authorization grants were added in beta to self-hosted Claude Managed Agents, as part of agent identity. That was one day after the beta launch for Claude Managed Agents on the Claude API.

In the self-hosted version, your server can get an OAuth access token for each agent, taking the place of a token that you supply yourself. Agents can then call MCP servers that an authorization server protects.